Priya, a data engineer, has two pieces of automation weighing in on what Claude may run in Claude Code. One is a shell script of her own that screens calls. The other is an add-on she installed that also gives verdicts on them. She wants to know which one speaks last.

Her script is a `PreToolUse` hook, a custom shell command that runs before the permission prompt. The add-on is a mod that handles the `tool.check` event. In Claude Code, such a mod gives its answer after the `PreToolUse` hooks have run.

Whether that later answer can undo her hook depends on her setup. With managed settings, a `managed-mcp.json` file, or a Team or Enterprise `/login` as the session's credential, a built-in guard loads by default and a hook's block holds against a mod that isn't her organization's. Without any of those, the mod can approve a blocked call.